**`claude_desktop_organization_required`**

This Claude Compliance API boolean reports whether members who also belong to another organization must switch to this one when they sign in to Claude Desktop. The admin setting is "Require this organization in Claude Desktop". Device management or another organization's settings can prevent the switch. The setting does not stop people from signing in with another account. It is part of the effective organization settings at GET `/v1/compliance/organizations/{organization_id}/settings`.